**Q: I learned that `ANTHROPIC_API_KEY` always beats a profile in the Anthropic CLI, so I unset it before using `ant --profile`. Still necessary?**

Not from `ant` 2.17.0 onward. In those versions, `--profile <name>` makes the request ignore three environment variables: `ANTHROPIC_API_KEY`, `ANTHROPIC_AUTH_TOKEN` and `ANTHROPIC_BASE_URL`. The flag is also strict. If the named profile (a stored login for the Claude API) doesn't exist or isn't logged in, the request fails instead of falling back to those variables. The exception is a credential passed with `--api-key-stdin` or `--auth-token-stdin`, which avoids that failure. Your old habit still matters when you choose the profile through `ANTHROPIC_PROFILE`, where the three variables keep winning.